**Confining a Claude Code job to staging**

Two independent limits keep a staging release job away from other environments. The first is credentials: the job's env includes `ANTHROPIC_API_KEY` and `DEPLOY_STAGING_TOKEN` but no other environment's token, so the dev and production MCP servers refuse it. The second is permissions: only the staging server's `release`, `status`, and `rollback` tools are pre-approved, and anything else that would prompt is denied. Claude Code applies that second limit through the `--allowedTools` and `--permission-mode dontAsk` flags:

```bash
claude -p "..." --allowedTools "mcp__deploy-staging__release,mcp__deploy-staging__status,mcp__deploy-staging__rollback" --permission-mode dontAsk
```